**Link to a specific existing conversation or project in Claude Desktop. How? What if the ID is wrong?**

Use one of these deep links, which Claude Desktop handles on macOS, Windows, and Linux:

```
claude://claude.ai/chat/{conversation-id}
claude://claude.ai/project/{project-id}
```

Replace the placeholder in braces with the ID of the chat or project. That ID is the UUID shown at the end of the chat's or project's URL in Claude, so you can copy it from there. When the ID is missing or invalid, Claude falls back to a list instead of the specific item: a chat link opens your recent chats, and a project link opens your projects list.